A developer's pair-programming chat tool, written in Python, holds sessions that last all day. She wants earlier discussion summarized automatically once the history gets large, and she needs to know exactly what to change in her request.

Compaction, a beta Claude API feature, summarizes earlier context server-side when input tokens reach the trigger (default 150K). Turning it on in the Python SDK takes the beta client method, a beta flag and a `context_management` edit:

```python
response = client.beta.messages.create(
    betas=["compact-2026-01-12"],
    model="claude-opus-5-6",
    max_tokens=16000,
    messages=messages,
    context_management={
        "edits": [{"type": "compact_20260112"}]
    }
)
```

The beta flag is spelled with hyphens, `compact-2026-01-12`, while the edit type uses an underscore, `compact_20260112`. Supported models are Fable / Mythos 5, 5.1 and 5.2, Opus 4.6 and later, and Sonnet 4.6 and later. Afterwards she appends `response.content` to the history so the returned `compaction` block is sent back.